**Is there one trick for changing both Claude's instructions and its toolbox mid-session, or are those unrelated problems?**

In the Claude Messages API they share a goal and a mechanism. Mid-conversation system messages (stable) change instructions, and mid-conversation tool changes (beta, turned on with a beta header) change which tools are available. Both preserve the cached prefix, the earlier part of the prompt that prompt caching reuses on later requests.

For either one, you append a message with `role: "system"` to `messages` at the point where the change should begin, and you leave the top-level `system` and `tools` fields as they were. A tool change puts `tool_addition` or `tool_removal` blocks in that message's `content` array. The two features run on the same models, `claude-opus-5-6` and `claude-haiku-5-5` among them.